**How an Agent SDK agent works through a task**

When an agent built with the Claude Agent SDK receives a task, Claude plans its steps, calls tools that read files, run commands, or edit code, and judges when the work is finished. The name for this mechanism is the agent loop. Python and TypeScript applications get it through the SDK. Programs in other languages can drive the identical loop by running the Claude Code CLI as a subprocess with the `-p` flag and `--output-format json`.